To tell whether a key number is plausible, an analyst can hold it against figures already known. Does a conversion rate lie between 0% and 100% and agree with the dashboard? Is revenue the right order of magnitude relative to known annual recurring revenue (ARR)? Does a user count line up with known monthly or daily active users (MAU/DAU)? These questions belong to the magnitude checks, or "smell test", of `/validate-data`, a skill in Anthropic's Data Analyst plugin.